If users on an older Claude Desktop version are offered no tags, or their WSL (Windows Subsystem for Linux) sessions are blocked, one possible cause is a configured list of more than 16 tags. Sixteen was the maximum until v20.24353.0 (2027-01-05), which allowed up to 64. The setting that holds the list is `usageTags`, which is in beta.